Getting a public link for an artifact made in a Claude chat on a Free, Pro, Max, or Ultra plan takes a click on "Publish," which also lists the artifact at claude.ai/artifacts. Team and Enterprise users click "Share" followed by "Share & copy link." Their link doesn't open for people outside the organization, and it exposes the chat's files and attachments to viewers, so a check for sensitive documents should come beforehand. An artifact that shows either of these labels in place of the usual "Share" options is a legacy artifact.